**Q: I'm drafting the email to our Anthropic account team about separating ZDR traffic on Bedrock, Google Cloud, and Foundry. What do I set up, and which identifiers do they want?**

For the models your terms cover, you have two groups of end customers (your platform's customers): those eligible for zero data retention (ZDR) and those who aren't. The setup differs by platform:

- **Amazon Bedrock:** Give each group its own AWS account, and send each group's account IDs.
- **Claude Models on Google Cloud (Google managed):** Give each group its own Google Cloud project, send the project numbers, and state which group each project serves.
- **Microsoft Foundry:** Give each group its own Azure subscription, place eligible end customers in one that has Legacy ZDR, and send each group's subscription IDs.